Whether a PagerDuty notification went by `sms`, `phone`, `email` or `push_notification` is recorded in `.channel.type` on a `notify_log_entry`. That is one of eleven kinds of log entry named by the pagerduty-api skill in Anthropic's claude-tag-plugins repository. The other ten are `trigger_log_entry`, `acknowledge_log_entry`, `unacknowledge_log_entry`, `assign_log_entry`, `escalate_log_entry`, `resolve_log_entry`, `snooze_log_entry`, `annotate_log_entry`, `responder_request_log_entry` and `status_update_log_entry`. The kind of an entry is given by its `type` field.